**Can I pull only the plugins created in a certain date range, like one month?**

Yes. List Plugins (`GET /v1/organizations/plugins`), the Claude API endpoint that Claude Enterprise organizations use to list Plugins, has four optional query parameters that bound the creation time: `created_at[gt]`, `created_at[gte]`, `created_at[lt]` and `created_at[lte]`. Each takes an RFC 3339 timestamp, and you can combine them to form a window. For March 2026, set a lower bound and an upper bound together:

```
created_at[gte]=2026-03-01T00:00:00Z
created_at[lt]=2026-04-01T00:00:00Z
```

Sending a single bound also works when you only care about Plugins created before or after some moment.